Generating images, video or audio with AI falls outside what Enrich Labs' marketing connector for Claude offers. Its marketplace listing says so in one line: "The connector does not provide AI image, video, or audio generation." The statement applies to Helena by Enrich Labs, the plugin that connects Claude to an autonomous AI agent for growth marketing.